**Helping Claude Code be confident in its results**

Claude's confidence in the results it produces in Claude Code depends on knowing clearly what counts as "correct". The user supplies that knowledge by spelling it out, and the time to do so is when writing the plan of action that Claude will later work through. This practice, a tip for a smoother coding phase, is called defining success criteria.